**Q: After a session ends, srt on Windows strips out every permission it added, so my folders are exactly as before. True?**

Not entirely. In Anthropic Sandbox Runtime (srt) on Windows (alpha), `reset()` removes the ACEs (access control entries) that the session added, with an exception: the write grants on `allowWrite` roots and the denies beneath them are kept for the next session. What does get removed is refcounted across the same user's concurrent hosts, using the per-user session DB. If a session ends uncleanly, a crash-recovery pass on the next `initialize()` does the cleanup.